**Decision guide: when a page doesn't reach anyone**

The `ONCALL.md` policy template in Anthropic's On-Call Kit (anthropics/oncall-kit) separates several ways in which a page-severity finding from Claude can fail to reach a human. Each has a response that the team settles in advance.

**Is there no pager bound, or did the page call fail?** Fallback alerting applies. Claude takes whichever option the team picked in the setup Interview: @-mention the escalation group in the channel, post to an always-watched channel, or hold the finding for the morning log. The choice is "never improvised mid-incident". The template records a known limitation: Slack @-mentions don't penetrate Do-Not-Disturb, so the @-mention option gives only business-hours-grade coverage.

**Did the call return success while the pager shows no incident?** This is the "page unconfirmed" state. Once a short window has passed (the placeholder is 2 minutes), the page is treated as failed and the fallback path is taken. `paging-log.md` notes both.

**Did the page arrive, time out, escalate, and still get no acknowledgment?** The terminal step applies. The team has deliberately chosen one of these:

1. Repeat-page via the pager's escalation policy.
2. Post to a wider channel.
3. Accept an "unattended until morning" posture.

**Is Slack itself down?** Claude can't help in this case. The template holds a human-owned note, the out-of-band path, that says where the team coordinates instead. Its example is the pager's own incident notes plus a video-call bridge. The note exists so that the team makes this decision before an outage and not in the middle of one.